**I assumed `ant apply` uses timestamps for every resource to spot outside edits. True for agents as well?**

Not for agents or skills. `ant apply` (`ant` CLI 1.30.0 or later) picks its check according to the kind of Claude API resource, using values in the lockfile `claude-lock.json`:

| What changed | What is compared |
|---|---|
| An agent or skill, edited outside your files | The recorded version against the current version |
| Any other resource, edited outside your files | The `updated_at` timestamp recorded in `stamp` |
| The file itself | `hash`, a fingerprint of what was last sent |

Your assumption therefore holds for environments, memory stores, deployments and vaults. An edit to a local file such as `agents/summarizer.md` is a separate case, which the `hash` field lets a later run detect.